Claude Design, Claude Slides, and Claude Docs each keep what a user makes at one shareable link, Anthropic said on September 16, 2026, when all three were in beta on paid plans. The link can be opened on a phone. To change the work, the user can select an element and move it, or tell Claude what should be different.